**Does the helper change `model` after a fallback answers?**

It doesn't. On the Claude API, a message thread (beta) keeps one model, so a turn written by a fallback model isn't stored and its `id` can't be continued. The SDK thread helper retains that answer and, on the following turn, uploads the entire conversation in a new create request with the developer's `model` and `fallbacks` unchanged. No failed continue request comes first. The signal that sets this off is a `fallback_message` entry in the response's `usage.iterations`.